A construction-estimating app keeps getting the same support ticket: a site foreman clicked "Connect Claude" and couldn't finish, or someone connected while unsure which company workspace they were in. The button currently has no text around it.

Linked billing, in beta under Claude Platform OAuth, has a customer approve your app once so that their Claude organization pays for their usage. Three messages in your product prepare real customers for that approval:

- Say who can approve: a person with the Admin or Billing role in their Claude organization.
- Beside the button, show which account in your product is being linked, such as the contractor's company name.
- Ask the approver to check the Claude account that the approval page displays.

The last reminder matters because the code exchange response doesn't say which organization the customer linked.